Within a week was the deployment time that Anthropic reported for each specialist agent in one company's rollout on Claude Managed Agents. Those agents covered four areas (product, sales, marketing and finance) and connected to Slack and Teams. Employees could assign a task and receive a deliverable such as a spreadsheet, slides or an app in return. The company that shipped them was Rakuten.